A hotel group is bringing each property's Claude organization under one parent organization. Ingrid, the project manager, keeps a tracker of which properties were accepted or turned down, updated from memory after calls.

Her developer can fill it from Claude's Compliance API feed, GET `/v1/compliance/activities`. The activity `org_join_proposal_decided` records an approve or reject decision on a proposal for an organization to join a parent organization. The boolean `approved` gives the outcome. The optional `incoming_organization_uuid` identifies the proposed organization, and it is not set on events recorded before that field existed. The `incoming_organization_id` field (for example "org_01HX...") is deprecated in favor of `incoming_organization_uuid`. In Python, with `activity` as one parsed record:

```python
if activity.get("type") == "org_join_proposal_decided":
    print(activity.get("incoming_organization_uuid"), activity["approved"])
```